Rounds of an eval hillclimb can be wasted entirely if the setting being changed never arrives where the work is done. In a Claude-powered app that spawns subagents, a change to model, effort or prompt may silently fail to reach them, which makes every round on that setting a no-op. The safeguard is to verify parameter propagation to each subagent, and to confirm as well that the recorded traces include the turns those subagents take.